**We publish a new version of our test-writer agent most weeks. Does an orchestrator we created last month use those versions automatically?**

No, it keeps using the version it resolved last month. In Claude Managed Agents (beta), an agent's configuration is snapshotted when the agent is created or updated, and that snapshot includes the `subagents.predefined_agents` list, which names the saved agents it may delegate to. Each referenced agent stays pinned to the version resolved at that moment, so later edits to the test writer's definition don't reach the orchestrator. Agents listed in `workflows.predefined_agents`, which dynamic workflows can use, are pinned in the same way. Both lists belong to the `multiagent_20261001` type of the `multiagent` block, which Amazon Bedrock doesn't offer.